The judge in the math-proof plugin's siege skill has three tasks once the workers of a round have answered its questions. It reads the answers, it rewrites the running summary, and it adds to the ledger. The ledger is a record of claims about the mathematics problem, each marked PROVED, REFUTED or OPEN. These tasks recur in every round of a siege run in Claude Code.